When `/claude-api managed-agents-secure` runs in the Claude Code terminal, its output is a report. The report lists the settings of the Claude Managed Agents agent that should be changed, drawn from comparing the agent's settings with Anthropic's published security guide. The command that produces this report is:

```
/claude-api managed-agents-secure
```